`mcp_server_name` is the field through which an MCP toolset in `tools` points at a server in `mcp_servers`, in the beta MCP connector of Claude's Messages API. It refers to the server's `name`, which must be unique. Every Model Context Protocol (MCP) server listed in the request has to be referenced by exactly one toolset. These Python SDK arguments pair one server with one toolset:

```python
mcp_servers=[
    {
        "type": "url",
        "url": "https://example-server.modelcontextprotocol.io/sse",
        "name": "example-mcp",
    }
],
tools=[{"type": "mcp_toolset", "mcp_server_name": "example-mcp"}],
```